**Diagnosing a 400 or 404 when targeting an organization's Plugins**

A 404 from a Plugin listing that targets a specific organization has three possible causes related to that target. The organization may not be a child of the key's parent, it may lack Plugins API availability (the API is Claude Enterprise only and excludes HIPAA readiness), or the key may be one that can name only its own organization. A 400 points to format: the value was neither a UUID nor an ID prefixed `org_`. Both codes come from `organization_id` on the Claude API's List Plugins endpoint, `GET /v1/organizations/plugins`.